`handle_tool_result`, a method that a Python Agent SDK todo tracker defines for itself, turns a `TaskCreate` result into a tracked task. It returns early in three cases: no pending `TaskCreate` call matches the result, `block.is_error` is true, or the output has no task ID. The `or {}` fallbacks protect against missing output. When every check passes, the task is stored with status `"pending"` and the display is redrawn.

```python
def handle_tool_result(self, block: ToolResultBlock, tool_use_result):
    create = self.pending_creates.pop(block.tool_use_id, None)
    if create is None or block.is_error:
        return
    task = (tool_use_result or {}).get("task") or {}
    if not task.get("id"):
        return
    self.tasks[task["id"]] = {**create, "status": "pending"}
    self.display_progress()
```